`ReadResourceResult`, the Model Context Protocol (MCP) 2026-07-28 result for `resources/read`, looks like this for a text file. The `contents` array holds one item with the file's `uri`, its `mimeType` and its `text`. The `ttlMs` value of 60000 hints that the client may cache the response for 60,000 milliseconds, and `cacheScope: "private"` limits reuse to the same authorization context.

```json
{
  "resultType": "complete",
  "contents": [
    {
      "uri": "file:///project/src/main.rs",
      "mimeType": "text/x-rust",
      "text": "fn main() {\n    println!(\"Hello world!\");\n}"
    }
  ],
  "ttlMs": 60000,
  "cacheScope": "private"
}
```